Before Claude can move data between a workbook, a deck, a document, and an email thread, the user should confirm a Pro, Max, Team, or Enterprise subscription, then get the Claude add-ins for Excel, PowerPoint, Word, and Outlook from Microsoft AppSource. Next comes opening every one of those apps and activating the add-in there a first time. Those steps cover the plan and installation requirements for cross-app mode in Claude for Microsoft 365.